Removing the memory content of a very large agent memory store may finish asynchronously, so the record of the store's deletion does not by itself show that content removal is complete. The Claude Compliance API identifies the deleted store in `memory_store_id` and may include `workspace_id`. Listed by `GET /v1/compliance/activities`, this record is the `PlatformMemoryStoreDeleted` object, with the type `platform_memory_store_deleted`.